The `id` attribute of a memory returned in `items` by the `anthropic_beta_memories` data source, part of the Anthropic Terraform provider, is the memory's unique ID. It has the form `mem_...`. When the memory's path within its memory store changes, the `id` stays the same. This is the value to pass in order to retrieve, update or delete the memory.